**`extra_body={"fallback_credit_token": ...}` in the Anthropic Python SDK**

In the Python SDK, `extra_body` carries the fallback credit token on a manual Claude Opus 4.8 retry after a Claude Fable 5 classifier block, and `betas` carries the required beta name. Both are added only when the token is not `None`. The `system`, `messages` and `tools` must be identical to the blocked request. This pattern is for applications not using server-side fallback.

```python
from anthropic import Anthropic

client = Anthropic()

def redeem_credit_after_block(blocked_response, messages, system=None, tools=None, max_tokens=1024):
    details = blocked_response.stop_details
    credit = getattr(details, "fallback_credit_token", None) if details else None
    kwargs = {"model": "claude-opus-4-8", "max_tokens": max_tokens, "messages": messages}
    if system is not None:
        kwargs["system"] = system
    if tools is not None:
        kwargs["tools"] = tools
    if credit is not None:
        kwargs["betas"] = ["fallback-credit-2026-06-01"]
        kwargs["extra_body"] = {"fallback_credit_token": credit}
    return client.beta.messages.create(**kwargs)
```